Nine models outside the Opus family can be requested on Claude Platform on AWS. Two IDs, `claude-haiku-5-5` and `claude-haiku-4-5`, belong to Claude Haiku. Three more, `claude-fable-5-2`, `claude-fable-5-1` and `claude-fable-5`, belong to Claude Fable. The remaining four are `claude-sonnet-5-6`, `claude-sonnet-5-5`, `claude-sonnet-5` and `claude-sonnet-4-6`, which make up the Claude Sonnet lineup on the platform.